To get the content of Cowork or Claude Code sessions, a Claude Enterprise organization can choose between two approaches. One is OpenTelemetry-based: Claude Code monitoring or Cowork's OpenTelemetry logging streams records to a collector and storage operated by the organization. The other pulls transcripts from Anthropic-hosted infrastructure using a Compliance Access Key. Anthropic recommends this second approach, the Compliance API, for retrieving session content.